An integration test at a car rental company reads a plugin's `plugin.json`, fetches the same plugin from the server, and expects matching keys and values. It fails on both counts. The Claude Enterprise Plugins API renames some manifest keys: the declared `name`, `displayName`, `description`, and `version` come back as `name`, `display_name`, `description`, and `manifest_version`. The last three are `null` when none is declared, so the test must allow for that. Values can differ too. A plugin synchronized from Git also has an entry in `marketplace.json`, the file listing the marketplace's plugins. That entry sets the plugin's `name` and can set the other three values. For a Git-synchronized plugin, a mismatch with `plugin.json` can simply reflect that entry, so the test should check it before reporting a failure.